Skills can fail to download, silently, in a self-hosted Claude Managed Agents container that receives its environment key only as `ANTHROPIC_ENVIRONMENT_KEY`. The cause is the skill-download client in the `ant` CLI, which recognizes just two variables, `ANTHROPIC_API_KEY` and `ANTHROPIC_AUTH_TOKEN`. The Docker sandbox for the MongoDB Atlas cookbook in anthropics/claude-cookbooks avoids the failure by handing each container the environment key a second time, under the name `ANTHROPIC_AUTH_TOKEN`.